**Step 1 of payroll-prep: fix the period**

Step 1 of the payroll-prep skill, from Anthropic's small-business plugin, is titled "Fix the period before anything else." It confirms the start and end dates of the pay period, the pay date and who is in the run. The roster check covers new hires who started mid-period, anyone terminated and anyone on leave. The skill warns that a wrong period duplicates or skips a week of someone's pay, and that this slip is surprisingly easy when a period straddles a month end.